An estimator at a shop that ships anodized parts gets a note reading "Packaging not stated." He cannot tell whether the gap affects his price or where he might look for the answer.

In Anthropic's Claude for Manufacturing plugin, the `customer-inquiry-intake` skill lists fields nobody stated in a missing register. Each entry records four things: the line, the field, why it matters, and where it should have come from. The skill's registers reference says the last two make an entry actionable, and calls the bare note a complaint. Its fuller version reads: "Packaging not stated — anodized parts ship with interleaving and that is unpriced if we do not know; it should have been on the customer's terms page." According to the reference, an entry written that way is a question that answers itself half the time.